Tearing down a Terraform-managed setup for Claude Managed Agents on Amazon Bedrock can't be undone for an agent, because the Anthropic Terraform provider archives it permanently. Memory stores and memories are deleted, not archived. Two of these beta resource types, Bedrock agents and Bedrock memory stores, carry deletion protection, which makes the provider refuse to destroy them while it is on. The command that produces these outcomes is `terraform destroy`.